**Does the advisor get its own rate limit pool?**

*I assumed advisor calls were separate from my normal traffic because they run server-side. I also call `claude-opus-5-6` directly elsewhere. And I'd see a 429 if the advisor got throttled, right?*

Both assumptions are off. In the Claude Messages API's advisor tool (beta), an executor model consults an advisor model, and those consultations come out of the same per-model rate limit bucket that direct calls to the advisor model use. With `claude-opus-5-6` as advisor, your direct calls and your advisor calls share one bucket.

Throttling shows up differently depending on which model hits it. A rate-limited advisor produces `error_code: "too_many_requests"` inside the `advisor_tool_result` block, and the executor carries on without that advice. A rate-limited executor fails the entire request with HTTP 429.